A cloud engineer at a logistics company runs inference through Azure and has been pasting credential details into chat messages for colleagues who set up Claude Desktop on 3P (third-party). He wants those details in managed configuration.

Four keys in the Connection category cover Azure AI Foundry authentication:

- `inferenceFoundryApiKey`: Azure AI Foundry API key
- `inferenceFoundryTenantId`: Entra ID tenant ID
- `inferenceFoundryClientId`: Entra ID client ID
- `inferenceFoundryAuthFlow`: Entra ID sign-in flow

Unless labeled otherwise, a key can go in an MDM profile or the local configuration file, or be returned from a bootstrap server. The deployment type affects his choice. The three Entra ID keys carry the Admin Console badge, so they also work with Admin Console deployments. `inferenceFoundryApiKey` has no such badge, so he plans on the standard routes if he supplies an API key.